**Is an encryption key of our own mandatory for customer-facing EFS on Claude? And whose key gets used?**

A customer-managed key is optional in Enterprise Frontier Safeguards (EFS). When there is one, it encrypts the data of the workspace that has EFS on.

Which key applies depends on who holds the key and bucket:

- **Your company holds them:** the EFS workspace uses your key, if you have one.
- **The customer holds them:** the customer's linked workspace uses the customer's key, if they have one.

The bucket is where safety data, such as encrypted copies of prompts and responses, is sent. Anthropic recommends that your company hold the key and bucket unless a customer needs their own. Offering EFS to customers is currently in beta.